**Displaying Zoom caption text: convert to UTF-8 first**

Before a Windows Meeting SDK app displays caption text, it should convert that text to UTF-8, as the Zoom plugin's captions guide in anthropics/knowledge-work-plugins advises under the pitfall "Unicode handling". The conversion is needed because the SDK supplies captions as wide strings, for example in the `ccMsg` parameter of the `onClosedCaptionMsgReceived` callback for manual captions. The SDK's type for these strings is `zchar_t*`.